**Does checking for `APIError` catch everything the Anthropic TypeScript SDK throws?**

*I've always treated `APIError` as the root error class in `@anthropic-ai/sdk`. Today an exception slipped past that check on a long non-streaming request. How?*

`APIError` has a parent class, `AnthropicError`, so it isn't the root. The SDK throws a plain `AnthropicError` when the failure is in the SDK itself, and a check for the child class `APIError` doesn't match an instance of the parent.

Your case is a typical example. The SDK estimates the duration of a non-streaming Messages request from `max_tokens`. Above 21,333, with no `timeout` set, it throws `AnthropicError` without sending the request. Add handling for `AnthropicError` alongside your `APIError` check to cover failures of this kind.